**Overgeneralizing from one case**

Overgeneralizing from one case means seeing a pattern in a single eval failure and rewriting the whole prompt around it. In hill-climbing a Claude-powered app against an eval, this is the most common way to make the score go down. The analyzer that proposes changes avoids it by citing the traces that motivate a change, describing the failing behavior instead of pasting failure content into the prompt, and scaling the change to how many cases show the behavior.